Tomasz used to ask his sales assistant for a quick landing page before demos, and for a best, likely and worst view of his quarter. After an update, both requests come back looking different, and he wants to know whether something broke.

Nothing broke. Version 2.0 of Anthropic's Sales plugin, in the GitHub repository anthropics/knowledge-work-plugins, kept two skill names while changing what they do. `create-an-asset` now builds customer decks, one-pagers and leave-behinds from the seller's account data, with no made-up numbers, rather than landing pages or interactive demos. `forecast` now writes a commit, best-case and pipeline narrative instead of best, likely and worst scenarios. Tomasz can keep calling both skills by the same names, expecting a deck or one-pager from the first and a narrative from the second.